**Organization-wide versus per-user activity in Claude analytics**

For a picture of activity across an entire organization over a range of dates, the Claude API offers `GET /v1/organizations/analytics/summaries`, known as Get Activity Summaries. When the question concerns individual users on one particular day, the call to make is `GET /v1/organizations/analytics/users`, whose results are paginated with a cursor. That second beta Organization endpoint is named List User Activity.